**`/claude-api` in Claude Code for Cloud KMS encryption keys**

`/claude-api`, entered in Claude Code with a request that names the feature, lets Claude Code set up customer-managed encryption keys (CMEK) with Google Cloud KMS. CMEK setup covers creating the key, giving Anthropic access to it, and putting it to use in Claude. The line to run is:

```text
/claude-api help me configure a customer-managed encryption key with Google Cloud KMS
```